For sandboxed environments, Anthropic's pptx skill (`skills/pptx/SKILL.md` in anthropics/skills) supplies the script `scripts/office/soffice.py`, which auto-configures the office suite that the skill depends on. That suite is LibreOffice, whose command is `soffice`, and it produces the PDF version of a deck. Turning the PDF into JPEG slide images relies on another listed dependency, the Poppler tool `pdftoppm`.